**While swapping in a new async result, should I clean out the old `wait` answer sitting next to it? It looks stale.**

Keep it. After you leave a Claude response out of `messages` (an empty one, say, or one that `max_tokens` cut off during a tool call), a new async tool result goes into the last `user` message, either as an added block or as a replacement for that call's earlier block. Nothing else in the message should change.

That rule covers your answer to a wait call, which is a call that Claude made to the `wait` tool to wait for async results. The answer says how that particular wait ended, so it stays in the Claude API request even beside the new result.